**How to cap spending on a Claude Managed Agents session in Python**

A session budget makes the platform stop issuing new model requests once a Managed Agents session's list cost reaches a limit you choose. List cost is everything the session consumes, priced continuously at public list rates. The budget is optional.

**1. Decide before creating the session.** Budgets are create-only. A session created without one cannot gain one later, and the attempt returns a 400. After creation, an update can do exactly two things to a budget: change the cap or remove it.

**2. Convert the limit to cents.** `max_list_cost.amount` is expressed in the currency's minor units, as an integer string greater than 0 with no leading zeros. Twenty-five dollars is `"2500"`, and fifty cents is `"50"`. A decimal form such as `"25.00"` is rejected. The field is a string so that float rounding never touches it.

**3. Pass `budget` to the create call** in the Python SDK's `client.beta` namespace:

```python
session = client.beta.sessions.create(
    agent=AGENT_ID,
    environment_id=ENVIRONMENT_ID,
    budget={
        "type": "limit",
        "max_list_cost": {"amount": "2500", "currency": "USD"},
    },
)
```

This session is capped at $25.00. `type` is always `"limit"`. `currency` is an uppercase ISO-4217 code, and `USD` is the only supported value.

**4. For sessions fired by a scheduled deployment, put the budget on the deployment.** A Managed Agents scheduled deployment can carry a budget, which is copied onto each session it fires. Its update rules are looser than a session's, because a deployment budget can be cleared and re-added.